The Step 4 re-probe in a cost-reduction search for a Claude-powered app covers exactly one cell, a single cheaper pairing of model tier and effort level, tested after the prompt climb. It does not re-open the search. Two outcomes are possible. If the cell passes the eval at a cost below the incumbent's (the configuration currently chosen), it is promoted and becomes what the final confirm run tests. If it does not, the incumbent stands.